Anthropic's tool use course, in the anthropics/courses repository on GitHub, lists six lessons in its table of contents. In order, they are:

1. "Tool use overview"
2. "Your first simple tool"
3. "Forcing JSON with tool use"
4. "The complete tool use workflow"
5. "Tool choice"
6. "Building a chatbot with multiple tools"

The course is about implementing tool use in workflows with Claude.